**Q: A colleague told me to "check the system card" for Claude Haiku 4.5. Is that a spec sheet with token limits and prices?**

Its subject is safety. The Claude Haiku 4.5 system card documents the safety evaluations of the model and the deployment decisions made for it. Anthropic publishes it at https://www.anthropic.com/claude-haiku-4-5-system-card, so that is where to go when you want to know how Haiku 4.5 was evaluated for safety.

For the spec-sheet numbers, use the model's overview page in the Claude Platform documentation instead. It gives Claude Haiku 4.5 a 200K-token context window, a 64K-token maximum output, and prices of $1 per million input tokens and $5 per million output tokens.